Two kinds of computer use workflow benefit from a recorded demonstration, according to Anthropic's May 13, 2026 guidance for Opus 4.6, Sonnet 4.6, Haiku 4.5 and Claude Opus 4.7. The first kind Claude usually completes but sometimes gets wrong, and a demonstration makes it more reliable. The second kind is out of reach with only a text prompt, and a demonstration makes it possible. Anthropic says capturing a demonstration and supplying it as context is simple to build and suits browsers and desktops alike. In Claude in Chrome the pattern is called "Teach Mode".